A coordinate from the Claude API that falls a little beyond the edge of the processed image would, once scaled up, fall beyond the edge of your original too. To prevent that, restrict the value to the resized image's width and height first and rescale second. The operation is called clamping, shown here in Python for a 1075x1520 image that a standard-resolution-tier model processes at 924x1307:

```python
x, y = min(max(x, 0), 924), min(max(y, 0), 1307)
original_point = (x / 924 * 1075, y / 1307 * 1520)
```